**Decision guide: diagnosing a failing controller in a Zoom Windows Meeting SDK app**

In the Zoom Windows Meeting SDK, an app reaches each meeting feature through a controller returned by `meetingService`, and it receives callbacks through a listener registered with `SetEvent()`. The architecture guide in the partner-built Zoom plugin, part of Anthropic's knowledge-work-plugins repository on GitHub, describes three symptoms and gives a cause for each.

**If the controller is `nullptr`,** the guide's diagnosis is that the feature is not available in this SDK app type or meeting state. Confirm that the app is in a meeting, which is the status `MEETING_STATUS_INMEETING`. Verify the SDK app's permissions in Zoom Marketplace. Keep in mind that some controllers are available only to hosts and co-hosts.

**If `SetEvent()` does nothing,** the stated cause is a forgotten Windows message loop. Callbacks require that loop.

**If a method returns `SDKERR_WRONG_USAGE`,** it was called at the wrong time or with insufficient permissions. Read the method's documentation for prerequisites, verify that the meeting is in the correct state, and check whether the app is host or co-host where that role is required.

The guide also offers a pattern named "check availability before use". It has two gates: the controller must exist, and the feature must report that it is available. Raw recording illustrates both:

```cpp
IMeetingRecordingController* ctrl = meetingService->GetMeetingRecordingController();
if (ctrl) {  // Controller exists
    SDKError canUse = ctrl->CanStartRawRecording();
    if (canUse == SDKERR_SUCCESS) {  // Feature available
        ctrl->StartRawRecording();
    }
}
```

The outer `if` handles the `nullptr` case, and the inner one keeps `StartRawRecording()` from running unless `CanStartRawRecording()` reports success.